The IT group at a manufacturer provides Claude through Microsoft Foundry, and a Ruby developer is building a bot that answers questions about maintenance manuals. The test environment has an API key, while production signs in with Microsoft Entra ID. The developer wants one class for both.

`Anthropic::FoundryClient` is the Anthropic Ruby SDK's client for Microsoft Foundry, and it comes as part of the main `anthropic` gem. Its constructor takes `resource:` together with `api_key:`:

```ruby
anthropic = Anthropic::FoundryClient.new(
  resource: "your-resource",
  api_key: "your-api-key"
)
```

For Microsoft Entra ID in production, the developer passes `azure_ad_token_provider:` in place of `api_key:`. The resource and key can also come from the environment instead of constructor arguments, by setting `ANTHROPIC_FOUNDRY_RESOURCE` and `ANTHROPIC_FOUNDRY_API_KEY`.